The `/claude-api build-eval` workflow treats re-runnability as a condition for using production data in an eval of a Claude application. Production transcripts and logs have the highest fidelity among input sources, but only data the team can keep supports repeated runs. If the data has to be deleted, the eval built on it cannot be run again next quarter. Such an eval is worse than a synthetic one that remains available to re-run.